**Now that I've set `fallbacks: "default"`, can I delete my refusal-handling code?**

Keep it. Server-side fallback, where the Claude API retries a declined request on another model, can still end in a refusal.

One gap is routing. Under `fallbacks: "default"`, a refusal category may be eligible for fallback and still have no recommended model to go to. In that case the request remains refused.

A second gap is the fallback model itself. It applies safeguards of its own, so the retry can be declined just as the first attempt was.

Some categories are also never retried at all: `general_harms` and `reasoning_extraction` are excluded, and Anthropic can exclude others for a given model. Your application needs a path for a final result that is a refusal.